For a weekend coding workshop, an instructor is building a small quiz app about Claude's tools. One flashcard covers the feature that lets Claude ask an application to run shell commands, and its data-handling fields are still blank.

That feature is the bash tool (`bash_20250124`), used on `/v1/messages` with the `bash` tool. It is a client-side tool run in the developer's own environment: Claude requests a command, and the application executes it and returns the output in a `tool_result` block.

The card needs two entries. For HIPAA readiness, the bash tool is eligible. For zero data retention it is also eligible, with one qualification: restrictions apply to Covered Models. A correct quiz answer therefore includes that exception, because "eligible for zero data retention" with no mention of Covered Models is incomplete.